**Q: My dashboard has a nearly black background. Am I right that passing that color to chartkit's theme function is enough to get a proper dark chart?**

That is right. In the graphing skill of Anthropic's claude-tag-data-viz plugin, the chartkit function `theme(bg, font)` derives foreground colors from the luminance of the background, so a dark `bg` produces a correct dark chart. The call sets matplotlib's rcParams and returns the resolved colors as fields: `bg`, `dark`, `text`, `muted`, `grid`, `spine`, `accent`, `secondary`, `series` and `font_css`. With chartkit imported as `ck`, a dark surface looks like this:

```python
c = ck.theme(bg="#0f1419")
```

Plotting code then uses fields such as `c.accent` and `c.secondary`.